Coaches on a marathon-training platform get a notice when an agent-built 16-week plan is approved or sent back. They complain that a one-word status tells them nothing.

The reason for the verdict is already in the event. Claude Managed Agents (beta, `managed-agents-2026-04-01`) runs each plan as an outcome, where a grader scores the work against a rubric and then emits `span.outcome_evaluation_end`. That event has a text `explanation` field, with content like "All 12 criteria met: revenue projections use 5 years of historical data, ...". It also carries its own `id` (such as `sevt_01jkl...`) and a `processed_at` timestamp (such as `2026-03-25T14:03:00Z`).

```python
def notice(event: dict) -> str:
    return (
        f"[{event['processed_at']}] {event['result']}: "
        f"{event['explanation']} (ref {event['id']})"
    )
```

Given the parsed event, this Python function produces a dated notice with a reference that a coach can quote.